Acceptable quality gives a cost sweep no reason to look at a stronger Claude model, even when the bill is high. That is how a configuration one tier up at low effort, which may be both cheaper and better, escapes testing. For an app on a current-generation model with a tuned prompt, the fix is to lower effort step by step from today's setting and always run that one higher-tier, low-effort probe as well. This pattern is steady-state tuning.